# Design note: who receives what a Claude Code hook outputs

A hook in Claude Code is a handler that fires at a lifecycle event and can answer with JSON. Three of its output fields address three different audiences.

**Claude only.** The `additionalContext` field puts a string into Claude's context window. Claude Code wraps the string in a system reminder and places it in the conversation where the hook fired. Claude picks it up on the next model request, and the person at the keyboard sees no chat message for it.

**The screen only.** A `MessageDisplay` hook, which runs while assistant text streams, can return `displayContent` inside `hookSpecificOutput`. That value replaces the text shown on screen. Both the transcript and what Claude sees retain the original wording.

**The terminal application.** The `terminalSequence` field carries an allowlisted escape sequence, such as an OSC notification or window title, that Claude Code emits in interactive sessions. This channel depends on what stands between Claude Code and the terminal:

- Under GNU screen, a background window's sequences don't arrive, so Claude Code's window has to be the one showing.
- Under tmux 3.3 or later, `allow-passthrough` has to be turned on. Add `set -g allow-passthrough on` to `~/.tmux.conf` and run `tmux source-file ~/.tmux.conf` in a shell to apply it.
- The tmux setting `on` admits sequences only from panes tmux is showing. From tmux 3.4, `all` also admits other panes in a session you're attached to. Whichever you choose, the option covers every program in those panes.